The access request in AWS is the first setup step for offering zero data retention (ZDR) to end customers, the customers your company serves, on Amazon Bedrock. Make it once for each AWS account, not in every region, and only when the admin who can accept the terms is ready. It can be made in the Amazon Bedrock console or with the AWS CLI. Choose the CLI if the admin is another person, if the console doesn't show the program or let you request access, or if you have many accounts.